**belongsTo grouping in tres-erp-rule-suggestions**

In `tres-erp-rule-suggestions`, a skill of the TRES Finance plugin for Claude Code, per-wallet transaction counts come from grouping `subTransaction` by `belongsTo` with an `aggregationLimit` of 500. Claude must cross-reference the `belongsTo` IDs with the wallet data to get identifiers and names. The wallet-by-asset-class cross-tab adds a second field and a higher limit:

```graphql
query {
  subTransaction(
    groupBy: ["belongsTo", "asset.assetClass.name"]
    aggregations: [{field: id, function: COUNT, alias: "count"}]
    aggregationLimit: 1000
  ) {
    groupedAggregations { groupKey results { alias value } }
    aggregationPageInfo { hasNextPage totalCount }
  }
}
```